When the job queue is full, a Java agent for a wind farm operator can't launch its turbine diagnostics, and the exception takes down the whole session, including another scan already in progress. The agent uses async tools on the Claude Messages API, where a slow call is answered with a `"running"` `tool_result` and finished later. It was built from the Java program in the tutorial "Build an async tool loop".

The tutorial's programs leave this step to the developer for their own tools. If a slow tool can't start, catch the error and answer the call with a `failed` result. Do the same when a quick tool fails, such as a sensor lookup that normally returns in seconds. The `failed` result tells Claude that the call has ended. The error must not end the loop, which goes on tracking the other running scan.